**Anthropic's Python async-tools example has both `MAX_WAIT_SECONDS` and `MAX_IDLE_SECONDS`. Looks redundant. Can I merge them?**

They cap different waits. With async tools on the Claude Messages API, slow calls run in your application, and Claude can call the wait tool when it has nothing else to do or say until a result arrives.

```python
MAX_WAIT_SECONDS = 600
MAX_IDLE_SECONDS = 1800
{"type": "wait_20261101", "name": "wait", "max_wait_seconds": MAX_WAIT_SECONDS}
```

`MAX_WAIT_SECONDS` limits one hold, the time you leave a `wait` call unanswered. It goes into the tool as `max_wait_seconds`. The API tells Claude that number, but your code must enforce it.

`MAX_IDLE_SECONDS` applies when there is no `wait` call: Claude has ended its turn and a call is still running. It limits how long the loop keeps going. Set it longer than your slowest tool takes.